"Which of these tokens go together?" asks the developer of a tabletop RPG campaign manager. He is about to invent his own grouping IDs, one for each game master and each organization she might belong to.

Signing in with Claude already groups them. When a user signs in and approves offline access, which lets the app keep its access, Anthropic makes a sign-in connection. The tokens from that sign-in belong to the connection, and so do the tokens from every refresh afterward.

Ownership is simple too, for sign-ins that ask only for sign-in scopes. The connection belongs to the user, not to an organization, and a user has at most one sign-in connection with a given app. One record per game master is enough. The feature is a Beta Service whose behavior can change and which might not suit production use.